**Bounding the context used by fetched page text**

Text from a fetched web page takes up tokens when it is included in the context. The Claude API web fetch tool, version `web_fetch_20250910` in the beta Messages endpoint, offers an approximate cap on those tokens. PDFs and other binary content fall outside the cap. The value must be 1 or more and is set with `max_content_tokens`.

```json
{
  "type": "web_fetch_20250910",
  "name": "web_fetch",
  "max_content_tokens": 5000
}
```